A machine running a Terraform release older than 1.9 doesn't meet the tooling prerequisite for an Enterprise Frontier Safeguards (beta) bucket on Google Cloud Storage. Setup calls for Terraform 1.9 or later together with the Google Cloud CLI. A second prerequisite concerns automated removal: if automation deletes buckets, custom roles, or grants in a given place, that place doesn't qualify as the Google Cloud project for customer-owned storage.